**Q: If a problem doesn't appear in the flag lists of my binder-gauntlet dossier, can I take it that the design is free of it?**

You cannot. The scope caveat in Anthropic's binder-gauntlet skill, which designs and checks de novo miniprotein binders, is written in `references/honest-limits.md` as: "Not checked (section 9) lists everything this dossier does not cover; absence from the flag lists above is not evidence of absence." A problem that is missing from the flags has not thereby been ruled out. Turn to dossier section 9, titled "Not checked", to see everything the dossier leaves uncovered, and read the flag lists alongside it before drawing conclusions about a design.